A home-repair advice chat shows an odd pattern in long conversations. Turn three was declined by the main Claude model and answered by a backup. Turn four went to the main model again, and so did turns five and six, as though the switch had never happened.

The app relies on client-side fallback, the beta middleware in the Claude Platform SDKs that retries a refused request on fallback models from the developer's list. The missing piece is the state object, which is where the record of which model answered is kept. Without that object, nothing records the answering model, so each new turn starts at the first model.

To fix it, the developer creates a state object for the conversation and passes that same object with every request in it. The homeowner's fourth message must carry the object that was passed with the third.